Which tool was invoked, with what arguments, and after what reasoning? A trace file (the saved transcript of one case in a claude-api skill eval of a Claude app) answers all three in a single entry. The tool goes in `name`, the pretty-printed arguments go in `content` as a string, and any preceding reasoning goes in `thinking`, which may be omitted, as it is here:

```json
{"role": "tool_call", "name": "get_quote",
 "content": "{\n  \"symbol\": \"AAPL\"\n}"}
```

Every invocation gets its own entry of this kind, marked by the role `tool_call`.